**Q: I have two IDs in my notes, one starting `capp_` and one starting `plugin_`. Which is which, and what JSON comes back when I ask for a Claude Tag Bundle's plugins?**

The `capp_` value identifies the Bundle, which gives Claude tools in the Slack channels and workspaces it's attached to. The `plugin_` value identifies a plugin. Reading a Bundle's plugins with the Claude Tag API (beta, for Claude Enterprise organizations only) returns both kinds:

```json
{
  "type": "bundle_plugins",
  "bundle_id": "capp_011CZkZjLP1cWxj5EtMmdgbq",
  "plugin_ids": ["plugin_01Hq3vX8kZcN2mB7pR4tY9wL"]
}
```

Here `type` is `bundle_plugins`, `bundle_id` names the Bundle, and `plugin_ids` lists the ID of each plugin on it. You send the `capp_` ID to choose the Bundle, and the `plugin_` IDs are what you add or leave out when updating its list.